Project instruction files such as `CLAUDE.md` appear as ordinary user-role content in Claude Compliance API local session transcripts. These transcripts cover sessions that run on users' machines and are available to Claude Enterprise organizations. Skill content appears when the client sends it as message content, and the transcript does not distinguish it from other user text.